Tunnel creation is the moment to configure identity-based authentication for an MCP tunnel on Claude Platform (research preview). Confirm three items:

- You have permission to manage federation rules.
- An OIDC issuer is registered.
- A federation rule exists with the `workspace:manage_tunnels` scope.

With these, Workload Identity Federation lets the tunnel stack in your network authenticate to the Tunnels API, an arrangement named programmatic access.